The Claude Code reference dev container, found in the `anthropics/claude-code` repository, starts in four steps:

1. Install VS Code along with the Dev Containers extension.
2. Clone `https://github.com/anthropics/claude-code` and open the clone in VS Code.
3. Click **Reopen in Container** at the prompt, or choose **Dev Containers: Reopen in Container** in the Command Palette.
4. After the build completes, press `` Ctrl+` `` to get a terminal, then sign in and begin your first session with this command:

```bash
claude
```